The operations director of a marketing agency is hesitant to keep Claude's processing in the United States, because he has heard it costs 10% more and he has multiplied the whole Claude bill, including 200 seats, by that figure.

His estimate is too high. US-only inference, a setting on usage-based Claude Enterprise plans, keeps inference (the model processing that generates Claude's responses) on servers in the United States. Turning it on leaves seat fees exactly as they were. The 1.1x rate touches usage only, and within usage it applies to Claude Opus 4.6, Claude Sonnet 4.6, and later models, measured against standard API rates. To correct the estimate, he removes the seat line from the multiplication and applies 1.1x only to usage on those models.